**Always-passing assertions in Agent Skill evals**

An always-passing assertion is a check that succeeds in both configurations of an Agent Skill evaluation: the runs made with the skill and the baseline runs made without it. An assertion is a verifiable statement about what the output should contain or achieve. When one passes everywhere, it tells you nothing useful, because the model already meets it with no skill loaded. It also inflates the with-skill pass rate without reflecting what the skill actually contributes. Once the benchmarks are computed, remove such assertions or replace them.